To learn which part of a request a broken Workspace Policy rule concerns, a Claude API client reads the error's details. After a `workspace_policy_violation` error from the Workspaces API, those details identify the request field that the rule covers. The one documented value is `"external_key_id"`, and the API may return others, so that value isn't the only possibility. The member carrying this information is `field`, its type is `WorkspacePolicyField`, and it belongs to the object `WorkspacePolicyViolationErrorDetails`.

```
WorkspacePolicyField = "external_key_id"
```